PPAP, as described by the Claude for Manufacturing supplier-quote-request skill, is the automotive production-part approval package. A supplier submits it at a stated submission level, and the skill stresses that the level changes the cost materially. Level 1 is a warrant. Level 3 is a full package with dimensional results, material and performance test results, process flow, PFMEA and control plan. According to the skill, quoting the wrong level is a real and unpleasant cost surprise, and one of the more common ones.